**We're moving a Claude Console automation job from an Admin API key to an `org:admin` token. Does the request header change?**

It changes only if the job sends the key in `x-api-key`. The APIs that manage a Claude organization, such as the Admin API, accept either credential in the `Authorization` header with the `Bearer` prefix:

```
Authorization: Bearer <credential>
```

That form covers an Admin API key and also an access token with the `org:admin` scope, which is the short-lived credential that acts as a person or a service account. The `x-api-key` header is an extra option for keys. If your job already uses `Authorization: Bearer`, swap the value and leave the header alone. If it uses `x-api-key`, move the token to `Authorization`.